# How to Run the Pre-Release Checklist for a Marketplace Command

Before a Claude Code slash command goes out through a marketplace, it can be checked against the pre-release checklist in `marketplace-considerations.md`. That file is a reference in the command-development skill of the plugin-dev plugin, in the anthropics/claude-plugins-official repository. The checklist is written as an HTML comment and has five categories, which the steps below follow in order.

1. **Confirm Functionality.** Verify that the command works on macOS, on Linux and on Windows through WSL. Test every argument, and make sure error cases are handled and edge cases are covered.

2. **Review User Experience.** The description should be clear and the error messages helpful. Provide examples, check that the first run goes well, and complete the documentation.

3. **Prepare for Distribution.** Remove hardcoded paths, document dependencies and make the configuration options clear. Set a version number and update the changelog.

4. **Inspect Quality.** The command should contain no TODO comments and no debug code. Its performance should be acceptable, its security reviewed and its privacy impact considered.

5. **Arrange Support.** Finish the README, write a troubleshooting guide, give a support contact, include a feedback mechanism and specify a license.

Each item is a Markdown checkbox. The Distribution block, for example, reads:

```markdown
Distribution:
- [ ] No hardcoded paths
- [ ] Dependencies documented
- [ ] Configuration options clear
- [ ] Version number set
- [ ] Changelog updated
```